`report-pack`, a skill in Anthropic's Small Business plugin, works from any single connected data source or entirely from an uploaded CSV or XLSX file. It is meant to be used when an owner asks for their report pack or their weekly or monthly numbers, or says things like "send me the usual report," "run my report pack," "set this up to come every Monday," or "I want these numbers on a schedule."